`docker compose up -d` starts the containers of the MCP tunnels quickstart for Claude Platform (research preview): the proxy, cloudflared and the sample MCP server. Two log searches follow, one for the proxy's routes and one for cloudflared's connections. The commands below are for macOS and Linux; in Windows PowerShell, `Select-String` takes the place of `grep`.

```bash
docker compose up -d
docker compose logs mcp-proxy | grep "route configured"
docker compose logs cloudflared | grep "Registered tunnel connection"
```